The board of a ski resort liked the slide deck on lift-ticket sales, then asked for something they could sort and filter. The analytics developer has a working deck request and wants the smallest edit that yields a spreadsheet.

Two things change in the Messages API request: the `skill_id` in `container.skills`, the list of Agent Skills Claude can use, and the prompt. Replace the PowerPoint Skill's `pptx` with `xlsx`, and leave the code execution tool in `tools`, since Skills require it. In the Python SDK:

```python
response = client.messages.create(
    model="claude-opus-5-6",
    max_tokens=16000,
    container={
        "skills": [{"type": "anthropic", "skill_id": "xlsx", "version": "latest"}]
    },
    messages=[{"role": "user", "content": "Create a lift-ticket sales tracking spreadsheet with sample data"}],
    tools=[{"type": "code_execution_20260521", "name": "code_execution"}],
)
```

The same edit reaches the other pre-built document types: `docx` creates a Word document and `pdf` generates a PDF.